**Q: Okta Configure SAML tab for Claude. What goes in each field?**

Four fields need values. Two are copied from the WorkOS setup flow in Claude's Identity and access settings, and two are fixed choices:

- **Single sign-on URL (ACS URL):** copy it from the WorkOS setup flow.
- **Audience URI (Entity ID):** copy it from the WorkOS setup flow.
- **Name ID format:** EmailAddress
- **Application username:** Email

The WorkOS flow is at claude.ai/admin-settings/identity for Claude Team and Enterprise plans and at platform.claude.com/settings/identity for Console organizations. These four fields don't finish the SAML work. You also add an Attribute Statement named `email` and upload Okta's Identity Provider metadata XML in the WorkOS flow.